**Twelve subagents on Claude Sonnet**

Twelve subagents carried out the main portion of Mike Krieger's migration from Python to TypeScript, and he used Claude Sonnet for that fan-out. Anthropic cites this in its article on large-scale migrations with Claude Code to show that smaller models can take on the implementing while larger models keep the reviewing. That division of labor sits inside a single architecture used from step 3, the translation step, to the end of the six-step process: the multi-agent loop of implement, review, and fix.